A developer building deployment tooling for a music-practice app dislikes hidden environment state. She would rather see the keyless Claude login settings right where they are used, in her code or on the command line.

Workload Identity Federation on Claude Platform is not limited to environment variables such as `ANTHROPIC_FEDERATION_RULE_ID`. The Anthropic SDK also takes the federation settings as explicit constructor arguments when the client is created. The `ant` CLI reads the variables as well, or accepts four flags:

- `--federation-rule`
- `--organization-id`
- `--service-account-id`
- `--identity-token-file`

The flags suit a job with a single `ant` command. With flags or variables, each command exchanges the identity token again, and by default Anthropic accepts a token with a `jti` claim only once. For a job that runs several `ant` commands, a federation profile, which caches the access token, is the better choice.